Someone at a wedding-photography marketplace emailed the booking system's password to the wrong address. The developer immediately removed the login that Claude used from Slack and is about to close the ticket as resolved.

The job is half done. What the developer removed was a credential in a Claude Tag Bundle, the place that holds secrets for outside services that Claude calls. Deleting one, which the Claude Tag API supports in beta for Claude Enterprise organizations only, ends Claude's access through it within about a minute. The deletion doesn't invalidate the secret at the outside service, so the password still works at the booking system for whoever received that email.

A leaked secret needs both actions: delete the credential from the Bundle, and revoke the secret at the service itself. The deletion is permanent, so if Claude needs the booking system again, add a credential and supply its secret.